Before a board meeting, a manufacturer's treasurer is asked how much of the company is funded by lenders and how much by owners. Two ratios in the 3-statement-model skill, from Anthropic's anthropics/financial-services repository, compare debt with equity, and they differ in the denominator.

Debt / Total Cap is Total Debt / (Total Debt + Equity), and the skill says it measures capital structure. Debt / Equity is Total Debt / Total Equity, which measures financial leverage. The first sets debt against debt and equity combined, while the second sets it against equity alone.

Both are among the skill's core credit metrics, which Claude displays on the Balance Sheet tab. The treasurer would need to ask for credit analysis unless her template explicitly requires it, because the skill tells Claude to skip it otherwise.